**Computer use and HIPAA: excluded, right?**

*I remember hearing that anything where Claude looks at a screen is ruled out for HIPAA. Still true?*

It isn't ruled out. The HIPAA status of Claude's computer use tool is eligible. The endpoint this status applies to is `/v1/messages`, the Messages API, used with the `computer` toolset or tool.

The computer use tool gives Claude screenshot, mouse and keyboard control of a desktop environment, and your application runs every call. HIPAA is listed separately from zero data retention. The tool is eligible for both, and the zero data retention status carries restrictions for Covered Models. Claude Managed Agents doesn't come into it, since the computer use tool is not available there.